Suppose enrollment in a device trial is halted tomorrow. A study coordinator helping to write the protocol wants to know who has to be told, who does the telling, and what becomes of the people already enrolled.

The FDA clinical protocol template in the clinical-trial-protocol skill, part of Anthropic's anthropics/healthcare repository, answers in Section 10.1.2, Study Discontinuation and Closure. For any study that is prematurely terminated or temporarily suspended, the Principal Investigator (PI) will promptly inform three parties: the study participants, the Institutional Review Board (IRB) and the sponsor. The PI also gives them the reason or reasons for the termination or suspension.

For the handling of enrolled participants after a premature termination, the template refers the writer to Section 7, Study Intervention Discontinuation and Participant Discontinuation/Withdrawal. The coordinator checks that part of the draft for that question.